**Request shape for an end customer without EFS (Python, Amazon Bedrock)**

*My wrapper around `AnthropicBedrock` always attaches `X-Amzn-Bedrock-ProjectIdentifier`. What goes in it for a customer who isn't on Enterprise Frontier Safeguards?*

Drop the header for that customer. Without Enterprise Frontier Safeguards (EFS), the request carries only the end customer's user profile ID and names no project:

```python
from anthropic import AnthropicBedrock

client = AnthropicBedrock(aws_region="us-east-1")

message = client.messages.create(
    model="us.anthropic.claude-fable-5-2",
    max_tokens=128,
    messages=[{"role": "user", "content": "Hello"}],
    user_profile_id="uprof_011CZkZCu8hGbp5mYRQgUmz9",
)
```

Amazon stores and reviews the request if it is retained. Because this example calls a Claude Fable model, your account's retention mode must be `aws_review` in that Region. Keep the header for EFS customers: a request that names no project can be served without EFS and with no error.